**What does the Science "auto mode" flag mean? I also need the ones for Academy and the watch.**

All three are booleans in the Compliance API's effective organization settings, returned by GET `/v1/compliance/organizations/{organization_id}/settings`.

`claude_science_auto_mode_enabled` reports whether members can use auto mode in the standalone Claude Science desktop app. Auto mode means that Claude approves its own actions.

`claude_academy_inference_enabled` reports whether members can use Claude in Claude Academy, and its admin label is "Claude in Academy". `claude_for_apple_watch_enabled` reports whether members can use Claude for Apple Watch, under an admin setting labeled "Claude for Apple Watch". If one is missing from the response, remember that settings your administrators cannot change are generally omitted.